Email List Growth - Automations.app, a plugin in the Claude marketplace, is meant to work alongside the email marketing tools a user already has. Its listing also mentions Poptin, but only as an option: "Use your existing email marketing tools or optionally try Poptin." Adopting Poptin is therefore not presented as a requirement for using the plugin's skills.